Devon, an IT administrator at a publishing house, keeps getting `404` when he asks the Claude API for his organization's baseline Claude Code configuration. He has retyped the path three times, assuming a typo.

On `GET /v1/organizations/claude_code/managed_settings/rbac_group_default`, a `404` has two stated causes that are unrelated to the path. Either the request lacks the beta header, or the organization is not enabled for this beta. Every request must include:

```
anthropic-beta: ce-claude-code-managed-settings-2026-10-06
```

Devon should first confirm that his HTTP client sends this header with exactly that value. If it does and the `404` persists, the other stated cause is that his organization has not been enabled for the beta. The endpoint is part of the Claude Code Managed Settings API, which is available to Claude Enterprise organizations only.